`dominant_type` is an `obs` column that gives each spatial spot one cell type label, derived from the per-spot proportions that DestVI deconvolution estimates. In the spatial transcriptomics reference of the scvi-tools skill, part of the Bio-Research plugin in anthropics/knowledge-work-plugins, it is built in two lines. `idxmax(axis=1)` picks the name of the highest `prop_` column for each spot, and `.str.replace('prop_', '')` strips the prefix to leave the cell type name.

```python
prop_cols = [f'prop_{ct}' for ct in cell_types]
adata_spatial.obs['dominant_type'] = adata_spatial.obs[prop_cols].idxmax(axis=1)
adata_spatial.obs['dominant_type'] = adata_spatial.obs['dominant_type'].str.replace('prop_', '')
```